Back from three days at a trade fair, a sales manager for a wine importer faces missed calls, unread texts and a stack of voice messages. He would like one overview of what happened while he was away.

That overview is the job of `communications-brief`, a skill in the RingCentral plugin for Claude. It produces a RingEX Phone communications brief drawn from recent calls, SMS, voicemail, contacts, presence and message-store data. The user chooses the time window that the brief covers, with options such as the last 24 hours, the last 3 days or the last week. For this trip the manager picks the last 3 days. On an ordinary morning the last 24 hours would suit him, and after a longer absence he could choose the last week.